A tester opens the app in Zoom with no call in progress and reports that the meeting name and share button are missing. In the Hello World Zoom App from the Zoom plugin, a partner-built Claude plugin in anthropics/knowledge-work-plugins, that behavior is deliberate. The page checks `context`, the `runningContext` value returned by the Zoom Apps SDK's `sdk.config()`:

```javascript
if (context === 'inMeeting' || context === 'inWebinar') {
  const meeting = await sdk.getMeetingContext();
  const user = await sdk.getUserContext();
}
```

Only in those two contexts does it display `meeting.meetingTopic`, or `meeting.meetingID` as a fallback, along with `user.screenName` and `user.role`. The same branch adds a Share App button whose handler calls `sdk.shareApp()`. Any other context gets the message "Open this app during a meeting for full features." The tester should repeat the check during a meeting or webinar.